**My check is `if email_verified == false, block`. With sign-in with Claude it never fires. What's wrong?**

The claim is never `false`. In ID tokens from signing in with Claude (beta), `email_verified` has two states: set to `true`, or left out. Invert your logic so that an address counts as verified at sign-in only when the claim is `true`, and regard a missing claim as unverified. You also need the `email` scope, since the claim depends on it.

That reading of absence holds at sign-in. ID tokens from a refresh never include `email_verified`, so its absence there says nothing. Store the address and its status at each sign-in. After a refresh, keep that status if the address is unchanged, and treat a different address as unverified.